No error code tells you that a field on a Claude Tag Bundle credential was too long, had too many or too few entries, or was out of range. The Claude Tag API (beta, Claude Enterprise organizations only) returns a `400` without one in those cases, unlike failures such as `credential_read_only` or `credential_auth_required`, which are named. After such a response, compare what you sent with the per-field credential limits, for instance 8,192 bytes for `password` or 1–16 entries for `headers`.